**Q: Where do I see how much web searching my org is allowed, and how do I get it raised?**

Open the Rate limits page in the Claude Console, at https://platform.claude.com/spending/rate-limits. It displays your organization's rate limit for Claude's web search tool.

Increases go through sales, and you contact them from that same page to request a higher limit.

The figure is useful when you plan large jobs on the Message Batches API, which throttles web search requests per organization to protect shared capacity. A large batch with many searches might take longer to complete, so check the limit before you submit one.